The spawn-script setup from self-hosted sandboxes is one way to run your own production workers for a self-hosted Claude Managed Agents server. It starts a separate container for each session, and `ant beta:worker run` runs inside that container. Use this per-session model for everything except a local experiment. Each container authenticates with the work item's secret, which the server accepts for that session only, and it doesn't receive the environment key (`ANTHROPIC_ENVIRONMENT_KEY`).